# Release channels in Claude Code

A release channel determines which versions of Claude Code an installation follows. Both background auto-updates and the `claude update` command follow it, and the setting that selects it is `autoUpdatesChannel`.

There are two channels. On `"latest"`, the default, new features arrive as soon as they are released, and that includes support for new models. On `"stable"`, the version is typically about one week old, and releases with major regressions are skipped.

An individual user can pick the channel in two places. Inside Claude Code, open `/config` and change **Auto-update channel**. Alternatively, add the key to `settings.json`:

```json
{
  "autoUpdatesChannel": "stable"
}
```

Switching to stable has a side effect. A native installation can move down to a version older than the one it currently runs. Pinning `minimumVersion`, a floor below which updates won't install, avoids that downgrade.

In an enterprise deployment the choice doesn't have to be left to each developer. Managed settings can enforce one consistent release channel across the organization.

Some installation methods select their channel another way and don't use `autoUpdatesChannel` for it:

| Installation | What selects the channel |
|---|---|
| Homebrew | The cask name: `claude-code` tracks stable, `claude-code@latest` tracks latest |
| apt, dnf, apk | The repository that the package comes from |

A Homebrew user who wants new features on release therefore needs the `claude-code@latest` cask, and a user of the apt, dnf or apk repositories changes channel by changing repository.